**An auction house's lot photos upload, but the appraisal message is rejected**

An auction-cataloguing app uploads photos of antiques to its self-hosted Claude Managed Agents server without trouble. The next request, a message asking the agent to describe a photo by its file ID, comes back with a `400` error. The developer had added a beta value to the upload code alone.

The Files API, which is in preview on self-hosted servers, expects `self-hosted-files-2026-12-09` on every request that uploads, lists, reads, downloads or uses a file. A message that points at a file in an `image` or `document` block is using that file, so it needs the beta as well. Adding the value to the message request supplies what was missing.

The value should go only to the self-hosted server. If the app also calls the hosted service, those requests must leave it out, because the hosted service refuses this beta.